**Service lifecycle in the Zoom Contact Center iOS SDK**

For the lifecycle of a service in the Zoom Contact Center iOS SDK, the partner-built Zoom plugin for Claude points to four methods. They are recorded in the plugin's iOS reference map, the file `ios-reference-map.md` in Anthropic's knowledge-work-plugins repository, which keeps them apart from interface methods such as `sharedInstance` and `chatService`. In the order the map prints them, the four are `initializeWithItem`, `login`, `logout` and `fetchUI`.

```
initializeWithItem
login
logout
fetchUI
```